Twenty is the largest number of Agent Skills that one Claude Messages API request may specify. Within that ceiling, a workflow that crosses document types or domains, such as generating a Word report and exporting it to PDF, or pairing custom domain logic with document generation, can be handled by listing each needed Skill in `container` alongside the code execution tool. The Skills then work together, a behavior known as composition.